Ravi, an operations lead at a logistics firm, has a summary that runs every Monday in Claude Desktop on 3P, and he notes its cost center in a spreadsheet after each run so that finance can allocate the spending.

Usage tags (beta) handle this without the spreadsheet. A tag is a cost label that the administrator defines and users fill in. Tags on scheduled tasks need Claude Desktop 19.28495.1 or later, and for a task outside a project the administrator must set the tag's `chatsAndSessions` field to `optional` or `required`. Ravi fills in the tag in the scheduled task's form, and each run gets the task's tags.

Sometimes Ravi asks Claude in a chat to schedule the work for him. A task that Claude schedules gets the tags of the chat or session that made it, so he confirms that chat's tags first.